Hannah, a DevOps engineer at a small software company, finished the on-call assistant exercise on Friday. Her agent traced the checkout errors to a deploy, but every alert and metric was mock data, and she now wants to study an example connected to a real service.

The recommended next step after the SRE / Incident Response Agent breakout of Anthropic's agent-sdk-workshop is the `observability_agent` example. It is in a different repository, anthropics/claude-cookbooks, at the path `claude_agent_sdk/observability_agent`:

```text
https://github.com/anthropics/claude-cookbooks/tree/main/claude_agent_sdk/observability_agent
```

What sets it apart is real GitHub integration. The workshop breakout runs on prepared service status, alerts, metrics, runbooks and post-mortems, so the cookbook example is where Hannah can see an agent working with an actual integration.